Two classes named `MessageCreateParams` exist in the Anthropic Java SDK, one in `com.anthropic.models.messages` and one in `com.anthropic.models.beta.messages`. A request that enables context editing, which is in beta, is built with the second and returns a `BetaMessage` from that same package. The constant to pass to `.addBeta()` does not contain the word "editing": it is `AnthropicBeta.CONTEXT_MANAGEMENT_2025_06_27`, from `com.anthropic.models.beta`.

```java
import com.anthropic.models.beta.AnthropicBeta;
import com.anthropic.models.beta.messages.BetaMessage;
import com.anthropic.models.beta.messages.MessageCreateParams;

BetaMessage message = client.beta().messages().create(
    MessageCreateParams.builder()
        .model(Model.CLAUDE_OPUS_5_6)
        .maxTokens(1024L)
        .addBeta(AnthropicBeta.CONTEXT_MANAGEMENT_2025_06_27)
        .addUserMessage("Hello, Claude")
        .build());
```